**"Did the chat freeze?"**

Hannah's printer-support chat, written with the Anthropic Python SDK, occasionally pauses to summarize a long conversation. Customers think it has crashed, and the summaries sometimes omit the printer model and the fixes already tried.

Her loop does manual context compaction: when tokens exceed a threshold, it makes an extra API call for a summary and replaces the history. The Claude Cookbook (November 2025) listed production adjustments that address both complaints.

For the pause, she displays an indicator such as "Summarizing conversation..." so users understand the wait. For the gaps, she tailors the summary prompt to the conversation type, since brainstorming, technical support and tutoring each call for something different, and makes sure it captures the domain-specific information her users care about. Hannah's prompt now asks for the printer model, the error messages and the steps attempted. A larger threshold than the 3,000-token demo value is also advised for real applications.